**Code review: two stray keys in a Claude Code plugin manifest**

A pull request adds this `plugin.json` to a Claude Code plugin:

```json
{
  "name": "DeployTools",
  "team": "platform",
  "userConfig": {
    "api_token": {
      "type": "string",
      "title": "API token",
      "description": "Token for the deployment API",
      "sensitive": true,
      "team": "platform"
    }
  }
}
```

**Blocking: `team` inside `api_token`.** The `userConfig` block declares the values that Claude Code prompts the user for, and the `type`, `title`, `description`, and `sensitive` keys here are fine. The added `team` key is not one that Claude Code recognizes. Options under `userConfig` are strict objects, so an unknown key is an error and the plugin will not load. The same strictness applies to `channels` entries, `lspServers` configs, and `monitors` entries. Please remove the key.

**Non-blocking: top-level `team`.** The same word is treated more gently at the top level. Claude Code strips an unrecognized top-level field and goes on to load the plugin, and `claude plugin validate` lists the field as a warning.

**Non-blocking: name and missing metadata.** `DeployTools` is not kebab-case, so rename it to `deploy-tools`. The manifest also has no `version`, `description`, or `author`. The validator warns about each of these kinds of issue.

**Note for CI.** Once the nested key is gone, `claude plugin validate` will report `Validation passed with warnings`, which means the manifest loads. If the CI job passes `--strict`, those warnings count as failures, so the non-blocking items would need fixing before the job succeeds.